Aisha, a startup founder, plans to paste a bare screenshot of her payment page and ask Claude for an opinion. A colleague asks whether adding a sentence or two would get her a more useful answer.

The design-critique skill in Anthropic's Design plugin (repository anthropics/knowledge-work-plugins) offers three tips on this. One is to share the context: a line such as "This is a checkout flow for a B2B SaaS" helps make the feedback relevant. Another is to specify the stage, because early exploration gets different feedback than final polish. The third is to ask for a focus: "Just look at the navigation" gives more depth on one area.

Following all three, Aisha would send the screenshot to `/design-critique`, say what the page is and who uses it, state that it is still in early exploration, and name the one area she wants examined closely.